**Q: Context7 for Claude: only two tools, correct? Names?**

Correct. The Context7 listing in the Claude marketplace (claude.com/marketplace/plugins/context7-connector) shows two entries under its Tools heading:

- `resolve-library-id`
- `query-docs`

Both names are lowercase and hyphenated. Context7 is described there as fetching up-to-date code examples and documentation into a large language model's context, and `resolve-library-id` and `query-docs` are the tools that the listing provides.